Due diligence findings, financial analysis, and deal terms are the three inputs that Claude is told to synthesize into one structured memo for an investment committee (IC) in a private equity workflow that Anthropic publishes on GitHub. Claude is instructed to load the `ic-memo` skill and draft the document. These directions come from the `ic-memo` slash command in the private-equity plugin of the anthropics/financial-services repository.